**When a plugin's language server needs a long time to start**

Some language servers, which give Claude diagnostics and code navigation in Claude Code, are slow to answer the initialize request. The default limit on requests is 60 seconds (`60000` milliseconds), which applies whenever the plugin author sets no limit of their own. Two changes to the server's entry in `.lsp.json` or `lspServers` handle a slow start. First, remove `startupTimeout` if the entry has it. Second, add `requestTimeout` with a value greater than the time the server needs to respond to initialize.